**Microsoft Foundry and Claude web search: I've heard both "basic only" and "filtering works." Which is true?**

Each statement has a basis, and hosting is what reconciles them. Web search is stable on Microsoft Foundry, and the platform's availability note names only the basic tool, `web_search_20250305`, without dynamic filtering. Dynamic filtering, where Claude uses code to strip irrelevant results before they reach its context window, is available for Foundry deployments that are hosted on Anthropic.

Find out how your deployment is hosted before sending `web_search_20260209` or a later version, which are the ones that filter. Outside Foundry, dynamic filtering is offered on the Claude API, Claude Platform on AWS and Claude Models on Google Cloud (Anthropic managed).